Judging whether an acquisition target is cheap or rich takes a comparison, since its valuation multiples alone cannot answer the question. That is the argument S&P Global's tear-sheet skill (anthropics/financial-services) gives for insisting on peers. Should the tools return no multiples for those peers, Claude still presents the target's own figures and names the chosen peer companies underneath the table. The rule governs the trading multiples table in Valuation Context, part of the Corporate Development tear sheet.